**The "Set by admin" label in Claude Desktop's model picker**

**Set by admin** appears next to a model in the model picker of Claude Desktop's Code tab when the organization's managed settings name that model in the `model` key. If the label shows, the model comes ahead of the user's last pick when a new local session starts, as long as the user can select it. The label marks a starting model and doesn't lock it: users can still pick another model for a session.